**We're on the Claude Team plan. My understanding is that we qualify for the Microsoft 365 connector, but I can't sign in to it until our admin does something first. Do I have that right?**

Yes, on both points. As of October 16, 2025, Anthropic said the Microsoft 365 connector for Claude was available to all Claude Team and Enterprise plan customers, so a Team plan qualified. The order of setup is fixed. An administrator must first enable the connector for the organization, and only after that can individual users authenticate with their own accounts.